Looking at a hole in last week's chart, an IT technician needs to know whether the morning job left nothing behind or whether it ran with files missing. The claude-for-manufacturing plugin in Anthropic's claude-plugins-official repository keeps those two cases apart. Its `morning-plant-pulse` skill writes a pulse day record, one row per site per production day, and the contract for that record tells readers how to handle absences.

If a day in the window has no record at all, the reader draws a gap labelled *no run for this day*. That differs from a record that exists with `data_complete: false`. In the second case a run did write the day, named the missing, stale or partial inputs in `gaps`, and may have stored metrics that are plotted and marked partial. The label on the gap tells the technician which situation applies.